**Q: So I've got my Bedrock session created from Go, which is great, but now I want to push events into it and then read back the events it holds. Which calls do that?**

Use the `Events` resource nested under sessions. In the Anthropic Go SDK's beta Bedrock namespace, `client.Beta.Bedrock.Sessions.Events.Send` sends events to a session with POST /v1/sessions/{session_id}/events and returns `*anthropic.BetaManagedAgentsSendBedrockSessionEvents`. To read events, `client.Beta.Bedrock.Sessions.Events.List` makes a GET request to that same path and returns `*pagination.PageCursor[anthropic.BetaManagedAgentsBedrockSessionEventUnion]`. Both take the session ID after the context, and both return an `error` as their second value.

```go
// sendParams is an anthropic.BetaBedrockSessionEventSendParams
sent, err := client.Beta.Bedrock.Sessions.Events.Send(ctx, sessionID, sendParams)

// listParams is an anthropic.BetaBedrockSessionEventListParams
page, err := client.Beta.Bedrock.Sessions.Events.List(ctx, sessionID, listParams)
```